**`failed` result for a stopped async tool call (Claude API)**

A `failed` result ends an async tool call early. Its `content` has three parts in order: what identifies the work (such as the job ID), any output not yet sent, and a closing statement.

```json
{
  "type": "tool_result",
  "tool_use_id": "toolu_01",
  "content": "Job 12: 150 of 228 tests done. This tool call was stopped before it finished. Its outcome is unknown.",
  "status": "failed"
}
```

This block only informs Claude that the call has ended. The work itself keeps going until the application stops it in its own code.